**What setting `time_bucket_width` requires**

`time_bucket_width`, which takes `1m`, `1h`, or `1d` and splits rows by UTC bucket, makes `ending_at` mandatory in Claude Platform's beta Usage and Cost Analytics API. The requirement holds for all three widths. The one-minute width adds a tighter range limit: with `time_bucket_width=1m`, a request can span at most 24 hours. A valid minute-level query string looks like this:

```
starting_at=2026-09-01T00:00:00Z&ending_at=2026-09-02T00:00:00Z&time_bucket_width=1m
```